A team that repeats the same workflows in Claude Cowork should consider building a custom playbook for them. Pre-written playbooks of this kind, covering common deliverables and team workflows, are called skills. Anthropic claims in the Claude Cowork Product Guide that they "materially improve output quality," and its tip on the subject reads "Use skills early and often."